**The portal gave an ID but no secret**

Following a colleague's instructions for connecting Claude Code to a scheduling service, a student intern named Elodie registers an app and receives only an ID. The instructions include a flag that asks for a secret, and she has nothing to type there.

Her app is a public OAuth client, one that has no secret. When an MCP (Model Context Protocol) server uses such a client, the server is added in Claude Code with only `--client-id`, and `--client-secret` is left out:

```bash
claude mcp add --transport http \
  --client-id your-client-id \
  my-server https://mcp.example.com/mcp
```

If Elodie had already added the server, she runs `claude mcp remove my-server` first. These OAuth flags apply only to HTTP and SSE transports. Once the server is added, she runs `/mcp` in Claude Code and follows the browser login flow.